`"websearch"` is a value of the `managedMcpServers[].server` enum in Claude Desktop's managed configuration. The enum gained it in v1.15962.0 (2026-06-25). An entry with this value sets up managed web search through Brave, Tavily, Exa or a custom provider. `managedMcpServers` is the MDM key for managed MCP (Model Context Protocol) servers, and its JSON counterpart is the array `mcp.managedServers`. The `customUrl` field applies only when `provider` is `custom`.

```json
{
  "mcp": {
    "managedServers": [
      {
        "name": "Web search",
        "server": "websearch",
        "provider": "<brave|tavily|exa|custom>",
        "headers": { "<header-name>": "<string>" },
        "customUrl": "<string, provider=custom only>"
      }
    ]
  }
}
```